To bring an agent up to its acceptance criteria, Anthropic's forward deployed engineers typically repeat a four-step loop. Every eval case is run, preferably several times. Subject matter experts read the traces, which include the output, tool calls, reasoning and intermediate results. Failures are grouped into clusters. Finally the system prompt, tools or skills are changed, and a fresh full run verifies the gain and rules out regressions. Step 08 of their playbook gives this iterative refinement of agent instructions against a benchmark the name hillclimbing.